`StdioServerTransport` is the class that starts a stdio MCP server on v1 of the TypeScript SDK, as shown in the mcp-builder skill's Node/TypeScript guide in anthropics/skills. It is imported from `@modelcontextprotocol/sdk/server/stdio.js`, constructed with no arguments, and passed to `server.connect()`, which is awaited. The guide lists stdio as the transport for local integrations and is meant only for projects that already depend on v1.

```typescript
import { StdioServerTransport } from "@modelcontextprotocol/sdk/server/stdio.js";

const transport = new StdioServerTransport();
await server.connect(transport);
```